Requests from a museum audio-guide backend began failing with validation errors in May 2025. The backend sends Claude an exhibit catalog as a document built from several content pieces, and it marks a middle piece for prompt caching, the feature that reuses prompt content across requests.

The marker's position is the cause. From May 1, 2025, the Claude API required cache control to be specified directly in the parent `content` block of `tool_result` and `document.source`. Placement was handled as follows:

- On the parent block: the required form.
- On the last block in `document.source.content` or `tool_result.content`: accepted for backward compatibility and automatically applied to the parent block instead.
- On any other block inside those two: a validation error.

The fix is to remove cache control from the middle catalog piece and specify it on the parent block.